**We split Claude traffic between Amazon Bedrock and Google Cloud's Google-managed offering. Does either platform rule out `application` or `passthrough` user profiles?**

Neither does. `application` and `passthrough` are the two access types for a user profile, and either one works on Amazon Bedrock and on Claude Models on Google Cloud (Google managed). Using those two platforms doesn't narrow your choice of access type.

Keep the Google product names straight, though. Claude Models on Google Cloud (Google managed) is a different offering from Claude Models on Google Cloud (Anthropic managed), and its user profile setup differs. For the Google-managed offering and for Amazon Bedrock, you create the profiles in an organization on the Claude API, or on Claude Platform on AWS instead, and link your projects or AWS accounts first.